An hour into a refactoring session, Owen, who works with a screen reader, wants to return to a question he asked earlier. Listening to the scrollback line by line is slow, and he needs a way to tell his own words from Claude's.

Claude Code's screen reader mode, available in version 2.1.181 or later through `claude --ax-screen-reader`, marks each part of the conversation with a label at the start:

- `you:` begins his messages.
- `claude:` begins Claude's replies.
- `tool:` begins tool activity.
- `Permission Required:` begins permission prompts.

Because the labels are searchable, Owen can use his terminal's search to jump around. Searching for `you:` moves between his prompts, and searching for `tool:` finds where tools ran.